**Q: Won't my agents break if `api.anthropic.com` isn't on the egress gateway's allowed hosts? This is self-hosted Claude Managed Agents on Kubernetes, and the commands only need our Git host.**

They won't break, and you should leave it off. These sandboxes don't need `api.anthropic.com`, since your server makes the model calls. Listing it opens a leak: code that brings a Developer API key of its own can send data out through it.

For commands that need only certain hosts, `egress.mode: gateway` in `cma-values.yaml` is the right choice. Sandboxes then reach your servers, the dispatcher and the hosts on your list, through the egress gateway.

Keep the list to the hosts that commands need. Sandbox code can send data to any listed host that accepts uploads, and a Git host is one of those.